**The advisor model's operating conditions**

The advisor model in the Claude API's advisor tool (beta) is the higher-intelligence model that an executor model consults for strategic guidance. It runs under its own system prompt, which Anthropic supplies. It has no tools and no context management. Of what it produces, only the advice text is delivered to the executor; the advisor's thinking is not passed along.